The Datadog plugin from Anthropic's plugin marketplace is the companion to the Claude Tag Datadog connector. Pairing the two means Claude knows how to call the Datadog API that the connector reaches. There are two ways to get the plugin. If the connector's connect form offers to include the Datadog plugin, leave that box selected. If the form makes no such offer, add the plugin on the Skills and plugins tab of the Claude Tag admin settings.